**When I nudge Claude to keep going without a token, it can still read the half-written block, right? It wrote the thing.**

It can't. In the Resumable Messages beta on the Claude API, asking Claude to continue an unfinished turn without a resumption token means adding a `user` message after the turn's complete blocks, and the incomplete block stays invisible to Claude. To make that text visible, copy it yourself into a `text` block and place that block last in the `assistant` message.

Do this before the request goes out, along with the rest of the preparation: results for `tool_use` blocks apart from skipped calls (error results, without running the calls, after a refusal), removal of unskipped server or MCP tool calls that have no result, and removal of `connector_text` blocks with no tool call or `fallback` block after them.